Sofia runs an internal tools newsletter and wants to announce what each newly uploaded plugin contains. So far she has been unzipping every archive to look through its folders.

The response from the Plugins API's Create Plugin endpoint, `POST /v1/organizations/plugins`, includes a `components` field that the upload script can pass along to her. In the endpoint's example Plugin object, `components` is an array, and its entry has a `description`, a `name` and a `type`:

```json
"components": [
  {
    "description": "description",
    "name": "review-pr",
    "type": "skill"
  }
]
```

Here the component is a skill named `review-pr`. A script can loop over the array and print those three values for each entry. The request itself requires an Admin API key with the `write:plugins` scope.

Access to the Plugins API is for Claude Enterprise organizations only. It is closed to Claude Platform (Claude Console) organizations and to organizations with HIPAA readiness enabled.